# Five misconceptions about the Anthropic Terraform provider

**"My profile has a `workspace_id`, so the provider is pinned."** It is not. A profile's `workspace_id` names the workspace to sign in to and is part of the credential, as are `ANTHROPIC_WORKSPACE_ID` and `ANTHROPIC_ORGANIZATION_ID`. Only values written in the provider block count as the `workspace_id` and `organization_id` arguments.

**"Setting `workspace_id` in the block switches workspaces."** On the Claude API this optional argument is a check. The credential decides where the provider acts, and a mismatch produces an error. The one exception is a personal or service account key scoped to the organization, which does act in the named workspace. The IDs (`wrkspc_...`) appear under Workspaces in the Claude Console.

**"Every colleague needs an `anthropic_workspace_member`."** That resource is for people with an organization role such as user or developer, and destroying it takes them out of the workspace. Organization admins and billing members hold a role in all workspaces already, so the API refuses to add or remove them.

**"Destroying `anthropic_federation_rule_workspace` always cuts off access."** It disables the federation rule in that workspace only, and a rule with `applies_to_all_workspaces` set to `true` stays enabled there. Destroying `anthropic_federation_rule` or `anthropic_federation_issuer` goes further and archives the object permanently.

**"Archiving a workspace frees its encryption key."** An `anthropic_external_key` configuration can be deleted by `terraform destroy` only while no workspace uses the key, and archived workspaces still count. Attachment is one-way. To drop the key from Terraform's management, use a `removed` block with `lifecycle { destroy = false }`.